**`ListVODChannelVideos`, `AddVODChannelVideos` and `DeleteVODChannelVideo` (Zoom Events API)**

`ListVODChannelVideos`, `AddVODChannelVideos` and `DeleteVODChannelVideo` manage the videos in a Video On-Demand (VOD) channel of the Zoom Events API. The first lists them with GET and the second adds videos with POST, both on the channel's `videos` path. The third deletes a single video from the channel with DELETE and also requires `{videoId}`. The partner-built Zoom plugin for Claude lists all three in its Events reference.

```
GET    /zoom_events/hubs/{hubId}/vod_channels/{channelId}/videos
POST   /zoom_events/hubs/{hubId}/vod_channels/{channelId}/videos
DELETE /zoom_events/hubs/{hubId}/vod_channels/{channelId}/videos/{videoId}
```